**Claude Tag and the Claude Code engine**

Claude Tag, Anthropic's hosted Slack app, runs the same engine as Claude Code. A person gives it work by tagging `@Claude` in Slack with a task, and that tag starts a session. The session doesn't run on the person's machine. It runs in a sandbox that the organization configures, and this sandbox is the same infrastructure that runs Claude Code on the web.